# Decision Guide: Which Claude Code Automation Fits the Need?

The claude-automation-recommender skill in the claude-code-setup plugin (repository anthropics/claude-plugins-official) contains a decision framework for choosing among five kinds of Claude Code automation. The questions below follow that framework.

**Does the work reach an outside system?** The skill recommends an MCP server, meaning an external tool integration. This covers services such as databases and APIs, documentation lookup for libraries and SDKs, browser automation or testing, team tools such as GitHub, Linear and Slack, and cloud infrastructure management.

**Is it a repeatable task or packaged expertise?** A skill is the recommendation for document generation (docx, xlsx, pptx, pdf), frequently repeated prompts or workflows, and project-specific tasks with arguments. Skills also suit applying templates or scripts, since they can bundle supporting files, as well as quick actions invoked with `/skill-name` and workflows that should run in isolation with `context: fork`.

**Should it happen automatically on a tool event?** Hooks fit repetitive post-edit actions such as formatting and linting, protection rules such as blocking sensitive file edits, and validation checks such as tests and type checks.

**Does it call for a specialist reviewer?** Subagents are recommended for specialized expertise (security, performance), parallel review workflows and background quality checks.

**Are several related skills needed?** A plugin, an installable collection of skills, is the answer when a project needs multiple related skills, pre-packaged automation bundles or team-wide standardization. The skill names specific choices: anthropic-agent-skills, a core skills bundle, for general productivity; the docx, xlsx and pdf skills for document workflows; the frontend-design plugin for frontend development; and mcp-builder for MCP development when building AI tools.